**Decision guide: paperwork tasks and the Paperform plugin for Claude**

The Paperform plugin for Claude bundles a Paperform connector, which connects to api.paperform.app, with seven skills: build-a-form, build-a-workflow, client-onboarding, document-to-form, event-registration-with-payment, send-for-signature and summarise-responses. Three of them deal with documents and agreements, and the questions below separate those three using the descriptions in the plugin's marketplace listing.

**Do you have a document that should become an online form?**
Use document-to-form. It accepts an uploaded PDF, a document or pasted text and converts it into an online Paperform form. Typical requests are "turn this PDF into a form" and "make this paper form online".

**Do you have an agreement that someone needs to sign?**
Use send-for-signature. This skill prepares a document in Papersign, the e-signature side of the plugin's work, starting from a template. Nothing goes out for e-signature until explicit confirmation has been given. It is meant for requests such as "send this for signature" and "get this contract signed".

**Do you need a full process for taking on new clients?**
Use client-onboarding. It sets up a flow that spans Paperform, Stepper (where workflows are built) and Papersign. You get an intake form, a workflow that records each new client in another app, and an agreement sent for signature.

The output distinguishes the first two cases: document-to-form yields a form to fill in, while send-for-signature yields a document to sign. An agreement for signature also appears in client-onboarding, but there it is one of three parts.